**We represent several clients. Out of the box, privacy-legal is meant to keep one client's files out of work on another's, correct?**

Correct, that is the specified default. The privacy-legal plugin in Anthropic's claude-for-legal repository keeps its practice profile in a practice-level CLAUDE.md, which has a `Cross-matter context:` flag. The flag is `off` by default. The plugin's matter-workspace skill, which gives each client or engagement its own folder under `matters/`, specifies that while the flag is off, a skill working in matter A never reads files in `matters/B/` for any other `B`. The skill calls this "the confidentiality guarantee the setting exists to provide."